Suppose a hook has to know the company gateway's address, and the gateway is configured only in the Enterprise Admin Console. From Claude Code 2.1.336, the hook isn't given it, though earlier versions handed it over. MCP servers and credential helpers are treated the same way, and any base URL other than the cloud provider's own service address is withheld too; only an address set by the managed settings or the developer reaches them. The fix is to define the address in the computer's managed `env`, such as `ANTHROPIC_BASE_URL` for a gateway.